**Q: Our Compliance API client validates generated-file ids with a regex for the `claude_gen_file_` prefix before downloading. Should we keep that check?**

Drop it. The `claude_gen_file_id` parameter of `GET /v1/compliance/apps/chats/generated-files/{claude_gen_file_id}/content` is meant to be handled as an opaque string: store it and pass it along unchanged, without parsing it or assuming a structure. The value `claude_gen_file_abc123` is only an example of what an id can look like.

What makes an id usable is where it came from. Every id listed in `chat_messages[].generated_files[].id`, in the response of `GET /v1/compliance/apps/chats/{claude_chat_id}/messages`, is accepted by the Compliance API's download endpoint for Claude-generated files. A pattern check on your side could only reject ids that the endpoint would have taken.